**Where exactly does the Bedrock client look for its region? I'm writing our ops runbook for `anthropic` Python SDK 1.x and want the precedence correct.**

`AnthropicBedrock` and `AsyncAnthropicBedrock` both resolve it in this order on 1.x:

1. The `aws_region=` argument passed to the constructor.
2. The `AWS_REGION` / `AWS_DEFAULT_REGION` environment variables.
3. The region configured for the boto3 session or `aws_profile`.

An explicit argument therefore beats the environment, and the environment beats the session or profile. Two notes belong in the runbook. The profile is now honoured for region lookup, which is new in 1.x. If none of the three supplies a region, the constructor raises `ValueError`; the 0.x fallback to `us-east-1` is gone.